A coding agent that works for more than 30 minutes with a token budget in the millions is the typical case for Claude's `xhigh` effort level. A task demanding the deepest reasoning and most thorough analysis is the case for `max`, where nothing but the output token limit restrains token spending. Both are values of the effort parameter on Claude Platform, and most, but not all, effort-capable models accept them.